# Troubleshooting: "Analyze Photo with Claude" isn't in Control Center or on the Lock Screen

**What the control does.** "Analyze Photo with Claude" is a control in Claude for iOS that quickly sends images to Claude for analysis from Control Center or the Lock Screen.

**Check the iOS version.** The control is available on iOS 18 and above. So are Claude's other iOS integrations: the Claude widget, the "Ask Claude" App Intent, and that intent's use in Shortcuts.

**Control Center won't open.** The gesture depends on the phone. On iPhones with Face ID, swipe down from the top-right corner. On iPhones with a Home button, swipe up from the bottom.

**The control isn't in Control Center.** Add it from the controls gallery:

1. With Control Center open, tap the Add button (plus sign) at the top left.
2. Tap "Add a Control" at the bottom of the screen.
3. Find and tap "Analyze Photo with Claude."

**The control is in an awkward spot.** Drag it to the position you prefer while editing.

**The control isn't on the Lock Screen.** The Lock Screen has its own procedure, which includes removing an existing control:

1. Touch and hold the Lock Screen until the customization screen appears, then tap "Customize."
2. Select the lock screen to modify.
3. Remove one of the controls at the bottom with the Remove button (minus sign).
4. Tap the Add button (plus sign) to open the controls gallery.
5. Scroll or search for "Analyze Photo with Claude," tap it, and tap "Done" to save.

With the control on the Lock Screen, you can access it without unlocking the device or opening the Claude app first.